The `compaction` parameter can be sent again on a conversation that already starts with an on-demand `compaction` block. In this Claude API beta (`compact-2026-09-04`), the block is a signed summary that stands in for earlier messages. A repeat request with `"compaction": {"type": "summarize"}` returns a new block that summarizes the old summary and everything after it. From then on, the application sends only the newest block.